**Q: Two lines in the MCP tunnel Compose file puzzle me. How can cloudflared reach another container through `localhost`, and why does `TUNNEL_TOKEN` have no value?**

Both are intentional in the cloudflared service written by the `/create-docker-mcp-tunnel` command:

```yaml
    command: tunnel --no-autoupdate run --url http://localhost:8080
    environment:
      - TUNNEL_TOKEN
    network_mode: "service:mcp-proxy"
```

`network_mode: "service:mcp-proxy"` puts cloudflared, the tunnel agent, in the same network namespace as Anthropic's mcp-proxy container. Inside that shared namespace, `localhost:8080` reaches the proxy.

Listing `TUNNEL_TOKEN` with no value passes the variable through from the `.env` file in the deployment directory, which Compose loads automatically. The token is the secret that authenticates the outbound tunnel connection, and you paste it into `.env` yourself.